The web-artifacts-builder skill is a skill that Anthropic created for building artifacts, the interactive content Claude displays alongside a chat in claude.ai. It draws on Claude's ability to use a computer and guides Claude to work with multiple files and modern web technologies like React, Tailwind CSS and shadcn/ui. Anthropic, describing it on November 12, 2025, said it began with a hypothesis: Claude would generate more impressive frontend artifacts if instructed to use richer tooling, just as a human developer limited to one HTML/CSS/JS file could make only very basic frontends.